**Q: I got a promotional email that says it's from Anthropic, the company behind Claude. Is there a quick way to tell whether their marketing team really sent it?**

Start with the sender's address. Anthropic sends all of its marketing emails from addresses ending in anthropic.com or claude.com, and those two endings are there to help you recognize legitimate marketing communications. Look at how the address itself ends. If a promotional message claims to come from Anthropic but its address ends in something other than anthropic.com or claude.com, it doesn't match how Anthropic sends marketing mail. Note that this rule describes marketing emails specifically. If the message still worries you after checking, the "How to Get Support" guide in the Claude Help Center explains your options for further assistance.